`max_tokens`, when set to a large value, determines how a request has to be sent through the Anthropic Rust SDK (beta): the SDK returns an error if such a reply isn't streamed. A setting like `.max_tokens(64_000)` therefore belongs with `create_stream()`. No event loop is required when only the finished message matters, since `accumulate()` and `final_message()` produce it directly.

```rust
let params = MessageCreateParams::builder()
    .model(Model::ClaudeOpus5_6)
    .max_tokens(64_000)
    .messages([question])
    .build();
let stream = client.messages().create_stream(params).accumulate().await?;
let message = stream.final_message().await?;
```